**Q: `reloadPlugins()` resolved without an error in my TypeScript Agent SDK app and wasn't held, yet the folder I passed in `addPlugins` isn't in `result.plugins`. Where do I look first?**

Look at `result.error_count`, the number of errors from loading plugins. If the folder doesn't exist, or the plugin inside it failed to load, that count is `1` or higher. The folder remains part of the session despite the failure, so fix it and reload without listing it in `addPlugins`:

```typescript
// q is the Query object that query() returned
const retry = await q.reloadPlugins();
console.log(retry.error_count, retry.plugins.map((plugin) => plugin.path));
```

The other cause to check is version. `addPlugins` requires Agent SDK v0.3.301 or later and Claude Code v2.1.301 or later, and an older Claude Code executable ignores the option.